A no-code chatbot builder already sends a user profile ID, the identifier that lets Anthropic tell each customer's traffic apart, on its customers' Claude API requests. Now the team wants a premium plan with a "we keep no data" option and figures that a toggle in the billing page is enough.

That option is zero data retention (ZDR), and offering it can add a step to user profile setup. The step applies when a company offers ZDR to its end customers, the customers who use Claude through its platform, in promptable offerings on certain models. If the premium plan falls in that group, the order of work is:

1. Accept terms that cover the end customers' traffic.
2. Check which end customers are eligible, and split traffic into workspaces.

A company that reaches Claude through a cloud platform first asks its account team whether it can offer ZDR.